A `server-side-fallback-2026-07-01` request that Claude refuses produces a fallback credit token (beta) with one extra allowance. If the fallback model rejects the value of `thinking`, `output_config.effort` or `output_config.task_budget`, the retry can delete that field. Replacing it with another value isn't part of the allowance. Tokens obtained under any other beta have no valid retry once the fallback model rejects a setting, effort and speed aside, and the request should then be retried without the token.